**`stop_reason` is `tool_use`, and the response also has an MCP connector call with no result yet. How do I reply when using async tools?**

In the Claude Messages API, when a response has an unfinished `server_tool_use` or `mcp_tool_use` block and stops with `tool_use`, answer its `tool_use` blocks in one `user` message, as usual. A call's first result can be a running result, which reports that the work is still in progress. Late results of earlier calls can go in that same message.

If the response includes a call to the wait tool, don't hold that wait call. The message can contain only `tool_result` blocks while the server tool or MCP call is unfinished, and the API runs that call when you send the request.